**Questions and answers: where the ip-legal interview's answers go**

The ip-legal plugin in anthropics/claude-for-legal starts with a skill called cold-start-interview. It questions the user and writes a practice profile that the plugin's other skills draw on.

*Which skills use the jurisdiction answers?*
The jurisdiction footprint, meaning where marks are registered, where patents are granted and where the user enforces, feeds /clearance, /fto and /portfolio. A clearance check or a freedom-to-operate (FTO) triage has to know which jurisdictions matter, and the portfolio register follows renewals in each of them.

*Where in the profile are those answers kept?*
They are recorded under `Registered in:` within the `## IP practice profile` section. The geography of enforcement is noted separately, in `## Enforcement posture`.

*What happens to the documents a user shares?*
Practice documents feed five skills: /cd, /takedown, /oss, /portfolio and /clause. The purpose is for those skills to work directly from the user's templates, enforcement triggers and portfolio data, where they would otherwise default to generic forms.

*Which skills use the enforcement posture?*
The posture is the practice's stance toward apparent infringement, chosen from Aggressive, Measured and Conservative. It feeds /infringe and /cd, and the skill states that each triage and each draft is run through the posture before the skill concludes.

*Do any skills draw on more than one of these inputs?*
Two of them do. The /portfolio skill is fed by both the jurisdiction footprint and the shared documents. The /cd skill is fed by both the shared documents and the enforcement posture.